**Why a subagent may not follow the selected style**

After switching Claude Code to a style such as Concise, the main conversation follows the new instructions while an ordinary subagent, a helper working in a separate context, responds as before. The reason is that such a subagent operates under a system prompt of its own, which output styles don't alter. One kind is the exception, because it takes over both the parent's entire conversation and its system prompt. That kind is a fork.